A trailing valuation multiple of 24.2x results when a price of 65.46 is divided by 2.70, the total of four quarterly earnings-per-share figures. That sample for ticker D shows the rule applied to every company in the report: latest price over the summed EPS of the most recent four quarters. Which four quarters exist is checked ticker by ticker in the file `peer-eps.csv`. The metric is LTM (last twelve months) P/E, as defined in the `earnings-preview-single` skill of S&P Global's plugin in anthropics/financial-services.